A recipe-sharing community lets strangers post messages with photo links, and an agent tags each dish. The developer switched off web search and browsing for the agent and assumed that nothing outside would be contacted.

On a self-hosted Claude Managed Agents server, web and MCP settings don't cover images and documents sent by URL. Even with web tools off, the Claude API can load them from any site, and a URL can carry data to the site that it names.

Check the URLs in messages from untrusted sources before sending them to a session. An organization admin can also turn off images and PDFs by URL in the Claude Console. This must be done in the organization that the server's Developer API key belongs to, and the setting then applies to every application in that organization.